**Multi-cloud setup here. How many different model strings do I need to keep in config for Claude Opus 4.8?**

Three strings cover all seven platforms, and a single one handles five of them. Pass `claude-opus-4-8` on each of these:

- Claude API
- Claude Platform on AWS
- Microsoft Foundry
- Claude Models on Google Cloud (Google managed)
- Claude Models on Google Cloud (Anthropic managed)

The remaining two platforms are both Amazon Bedrock, and each has its own prefixed ID. Amazon Bedrock takes `anthropic.claude-opus-4-8`, while Amazon Bedrock (bedrock-runtime) takes `global.anthropic.claude-opus-4-8`. In practice your config can treat `claude-opus-4-8` as the default and override it only for those two. Claude Opus 4.8 is a legacy model, and Claude Opus 5.6 is the current Opus model.